Ralph Loop is a plugin for Claude Code, kept in Anthropic's GitHub repository anthropics/claude-plugins-official under the directory plugins/ralph-loop. It implements the Ralph Wiggum technique, an iterative development methodology based on continuous AI loops. Geoffrey Huntley pioneered the technique, which takes its name from the character in The Simpsons. The plugin runs the loop inside the current Claude Code session.